Lena maintains an internal automation that launches Claude Code with a restricted set of settings. Her telemetry shows old transcripts aren't being cleaned on those runs, and a colleague's desktop sessions show a different pause message.

Both explanations are in the `skip_reason` attribute of the `claude_code.retention_sweep` OpenTelemetry event (Claude Code v2.1.227 or later), which appears when Claude Code pauses the sweep that deletes data older than `cleanupPeriodDays`.

Lena's runs report `"user_source_disabled"`. User settings are excluded, for example through the `--setting-sources` flag or the SDK's `settingSources` option, and none of the enabled sources supplies `cleanupPeriodDays`.

Her colleague's sessions report `"remote_settings_unknowable"`. That value comes from a session in Claude Desktop's Code tab on a third-party deployment that asked for server-managed settings and got no usable response. Since `cleanupPeriodDays` could be set to something Claude Code can't see, the sweep is paused.